The head of IT at a consulting company has been asked to give all employees an AI assistant. He wants one rollout for analysts and engineers alike, with a way for his own team to manage it and see how it is used.

Claude Enterprise, Anthropic's offering for deploying Claude to a workforce, is built for this case. It gives every employee secure access to Chat, Claude Cowork, Claude Code and the company's connectors, which link Claude to tools the company already uses. Engineers get Claude Code in the same deployment that gives everyone else Chat. For his department, Anthropic says Claude Enterprise provides the admin controls, management and visibility that IT and security teams need.